**Sending per-message effort to an unsupported Claude model**

Not every model accepts a `system` message that resets the effort level, the beta known as per-message effort. Claude Fable 5 is one that rejects it, with a 400 status. The wording depends on the platform. On Amazon Bedrock, Claude Opus 5 joins the unsupported models in answering `Extra inputs are not permitted`. The standard message for a model without support is `output_config.effort requires a model that supports per-turn effort; this model does not`.